**Inventory-planner skill: the most damaging error**

The inventory-planner skill in Anthropic's small-business plugin has a gotchas reference that singles out one mistake as "the most damaging error in the whole skill": counting a stockout as zero demand. The reason given is that the error reinforces itself. The item ran out because it sells, the days with zero sales drag down its velocity (units sold per day), the next order comes out smaller, and the item runs out sooner.